# Annotated message: three calls, three outcomes, one reply

A response from `claude-opus-5-6` on the Claude Messages API called three custom tools at once: `lint`, `fetch_config` and `build_image`. The linter finished, the config fetch broke, and the image build needs several minutes. With async tools (Claude Opus 4.8 and newer models), the application replies without waiting for the build:

```json
{
  "role": "user",
  "content": [
    { "type": "tool_result", "tool_use_id": "toolu_11", "status": "completed", "content": "No lint warnings." },
    { "type": "tool_result", "tool_use_id": "toolu_12", "status": "failed", "content": "Config file not found." },
    { "type": "tool_result", "tool_use_id": "toolu_13", "status": "running", "content": "Build still running. Job ID: build-77." }
  ]
}
```

**The message as a whole.** Making one call async leaves the usual rule in place: the other calls from that response are answered in this same message.

**`toolu_11`.** `completed` closes the call. Deleting the field would change nothing here, since a block with no `status` and no `is_error` also means that the call has ended.

**`toolu_12`.** `failed` closes the call and marks an error. The block could use `is_error: true` in its place, but it can't have both fields. Its `content` has to be non-empty text.

**`toolu_13`.** `running` keeps the call open for further results, and sending it as the first result is what makes the call async. The other two values don't have that effect. The wording of `content` doesn't either: a first result that says "still running" without a `status` is final, and no late result is accepted for it.

Because of the third block, the request's `tools` must include the wait tool, `{ "type": "wait_20261101", "name": "wait" }`. In batch processing none of these blocks would be allowed, since `status` can't appear on a `tool_result` there.